For months, a ski resort's guest assistant felt instant. Its only tool looked up conditions with arguments like `{"location": "Paris"}`. Then the marketing team asked for a second tool that takes a full HTML newsletter written by Claude, and that call leaves the stream empty for a long time. Nothing else in the code changed.

Both tools get the same treatment from the Claude API: by default, each tool-input parameter is buffered and validated before any of it is streamed. With a one-word argument the wait is invisible. With a file body, a code block or a document, the entire parameter has to be generated first, so the wait is plain to see.

The fix for streamed requests is `"eager_input_streaming": true` on the tool definition. It removes the buffering and also the validation guarantee, so the app has to handle invalid JSON.